Claude can take over the research that comes before a sales conversation. With a customer relationship management (CRM) system connected, it pulls opportunities comparable to the deal at hand and analyzes them in seconds. The salesperson sees the patterns that matter for the current conversation, such as how similar deals tended to go, and no longer has to search records by hand to remember which past opportunities resembled this one.